Watching what a Cardputer-Adv writes to its logs is one of the tasks covered by the `cardputer-buddy` skill from Anthropic's cwc-makers plugin. The documented command passes one option, `--port`, followed by the device's port:

```bash
python3 buddy/scripts/tail_serial.py --port <PORT>
```

The tool invoked here is `tail_serial.py`, which sits with the other Cardputer Buddy dev loop scripts in `buddy/scripts/`.